A reviewer who must sign off on a company report sees a large estimate of potential sales. She has two questions: how was that number reached, and where can she check the material behind it?

The Task 1 (Company Research) document from Anthropic's initiating-coverage skill, in the equity-research plugin of the financial-services GitHub repository, has a place for each answer.

The Market Opportunity section, targeted at 500-700 words, covers TAM (total addressable market) sizing and methodology, market growth projections, the company's serviceable market, market share opportunity, and penetration strategy. Methodology is on that list, so the approach behind the estimate is meant to appear with it.

The document ends with a Data Sources section. It lists all sources used, includes their dates and URLs, and organizes them by source type.